`github.com/anthropics/anthropic-sdk-go/v2` is the module path of version 2.0.0 of the Anthropic Go SDK, the first Go release to use Claude API version `2026-10-21`. Upgrading takes two actions. First, change each import of `github.com/anthropics/anthropic-sdk-go`, and of its packages such as `github.com/anthropics/anthropic-sdk-go/option`, so that it starts with `github.com/anthropics/anthropic-sdk-go/v2`. Then run the command below. Amazon Bedrock calls to models numbered 4.6 or lower should stay on their current SDK version.

```bash
go get github.com/anthropics/anthropic-sdk-go/v2
```